**Nothing committed until someone says so**

A developer who runs a measured latency search on a Claude API project decides when anything is committed. After a result is chosen, its changes are applied singly as uncommitted edits; if the developer is away, each change becomes its own patch file. Committing the report and the timing code is offered separately, with "don't commit" as an option. Before a result is chosen, while configurations are still being compared on the eval, every trial setting is confined to the test runner or kept behind a flag.